**No new thinking means nothing to validate, surely? I've switched Claude Haiku 5.5 to disabled thinking and need to fix a typo in turn two.**

Old blocks still count. On Claude Haiku 5.5 with `thinking: {"type": "disabled"}`, the prefix check, which tests that the conversation before a replayed `thinking` block is unchanged, still covers the blocks already in the history. An edited history sent that way with only the preserved-thinking beta header was observed to list `thinking_mismatch_allowed`.

`drop_block` can't rescue the request, because `block_binding` with disabled thinking is a 400. That leaves two options: keep the history append-only and leave the typo alone, or fix it and strip the thinking blocks from turn two onward.